Priya builds a travel-booking assistant on Amazon Bedrock with Managed Agents. Every conversation starts from nothing, so she wants a dedicated place where her agent's memories can live, and she needs to know which address to call to set one up.

The Claude API beta on Amazon Bedrock offers a memory store for this, a named container for agent memories. Priya creates one by sending a `POST` request to the path `/anthropic/v1/memory_stores` on the Bedrock host for her AWS region:

```
POST https://bedrock.$AWS_REGION.amazonaws.com/anthropic/v1/memory_stores
```

She replaces `$AWS_REGION` with her region. The path begins with `/anthropic/v1/`, and the method is `POST`. The response is the new `memory_store` object, including the `id` she later uses to attach the store to a session.